Cleaning a standalone .xlsx file and cleaning a sheet open in Excel call for different tools. For the file, Claude uses Python and openpyxl. For the Excel Office Add-in, it calls Office JS directly inside `Excel.run(async (context) => {...})`, gets data from `range.values`, and puts formulas into a helper column like this:

```js
range.formulas = [["=TRIM(A2)"]]
```

Working in Excel does not remove the choice between an in-place change and a helper column. These instructions come from clean-data-xls, a spreadsheet-cleaning skill in Anthropic's anthropics/financial-services repository.